**Finding policy changes versus writing them in claude-for-legal**

Identifying which policy must change after a new regulation and drafting the revised language are handled as separate steps in Anthropic's claude-for-legal repository. The drafting falls to policy-drafting, or a human can do it. The identification step, which points out what needs updating without producing the updated text, belongs to policy-diff, a skill in the regulatory-legal plugin. Someone who runs that skill should therefore expect a gap analysis against the policy library and not a rewritten policy.